Understanding how deployment and approval work in the Zoom Marketplace is the first need when rolling a Zoom app out across an account, and the skill assigned to it is `zoom-general`. Automating admin tasks, where that is supported, comes second and is optional; the skill for it is `zoom-rest-api`. This two-step ordering appears in the "Skills Needed" table of "Enterprise App Deployment (Account-Wide Install / Approval)", a use-case guide in the Zoom plugin for Claude in the anthropics/knowledge-work-plugins GitHub repository.